**The proxy's server certificate and new tunnel routes**

The proxy's server certificate in a Claude Enterprise MCP tunnel must cover the hostname of each route you add. A wildcard certificate, such as the one from the setup component, covers a new route's hostname already. Any other kind of certificate has to be renewed with one that also covers the new hostname. Checking the certificate is the first step when adding a route for another MCP server.